Three wishes sit on the backlog of a kitchen-remodeling planner built on Claude Opus 4.7. The agent should read detailed floor plans, work harder on very long jobs, and know how many tokens it has left. The developer wonders which of these needs an opt-in on the request.

All three features arrived on April 16, 2026 with Claude Opus 4.7, and only one required a beta header:

- **Task budgets**, an advisory token budget for a full agentic loop, launched in beta and needed the `task-budgets-2026-03-13` header.
- **The `xhigh` effort level**, placed between `high` and `max`, needed no beta header.
- **High-resolution image input**, up to 2,576 pixels on the long edge, was automatic and needed no beta header.

So the planner adds one header, for task budgets. The developer should also expect floor plans to use up to approximately 3x more image tokens than on prior models.